Interrupt events (`user.interrupt`) in Claude Managed Agents cannot be reliably looked up by event ID, because the current implementation may leave their IDs empty. When troubleshooting, identify one by its `processed_at` timestamp together with the IDs of the events around it. This method does not apply to an interrupt sent while the session is paused at its budget cap: such an event is never persisted, so no record exists to be located.